An integration that read effective organization settings through the Compliance API before June 30, 2026 may now see 403 Forbidden on the same request. This happens when its Compliance Access Key holds only the scope that the endpoint demanded back then. Creating a new key with `read:compliance_org_data` fixes the failure. The old scope, `read:compliance_org_settings`, has been retired, so key creation no longer offers or grants it.